The `inline_agents` switch in Claude Managed Agents (beta) takes `{type: "enabled"}` or `{type: "disabled"}` and is enabled when left out. In a `multiagent_20261001` config, enabled `workflows` and enabled `subagents` each have their own. Disabling it while `predefined_agents` is empty returns a 400, so the example lists an agent.

```json
{
  "type": "multiagent_20261001",
  "subagents": {
    "type": "enabled",
    "predefined_agents": ["agent_abc123"],
    "inline_agents": { "type": "disabled" }
  }
}
```